An operations engineer at a brokerage inherits an AI agent that runs well on a developer's laptop. Moving it to production means it must remember earlier work, run code, act on websites and be monitored, and he has no wish to build and maintain all that himself.

Amazon Bedrock AgentCore is the AWS offering for deploying and operating agents at scale. Anthropic's financial services guide to building autonomous AI agents describes it as providing purpose-built services and tools to handle dynamic agent workloads. The capabilities it names include secure identity management, memory, code interpretation, web automation, gateway and observability. The guide says these work together to eliminate the need to manage complex agent infrastructure. The engineer's four needs line up with memory, code interpretation, web automation and observability.